**Loading a plugin stored beside a TypeScript script**

When a plugin lives in `plugins/my-plugin` next to a TypeScript file, a plain relative path may not reach it, because the Claude Agent SDK resolves relative plugin paths against the `cwd` option. Anchoring the path to the script avoids that dependency. Build a URL from `"./plugins/my-plugin"` with `import.meta.url` as its base, and convert it to a file system path with `fileURLToPath` from `node:url`.

```typescript
import { query } from "@anthropic-ai/claude-agent-sdk";
import { fileURLToPath } from "node:url";

const pluginPath = fileURLToPath(new URL("./plugins/my-plugin", import.meta.url));

const q = query({
  prompt: "Hello",
  options: { plugins: [{ type: "local", path: pluginPath }] }
});
```